`client.Beta.Organization.ComplianceSettings` is a beta resource in the Anthropic Go SDK (anthropic-sdk-go) with two methods. `Get` reads an organization's compliance settings with GET /v1/organizations/compliance_settings, and `Update` changes them with a POST to that same path. Each method has its own params type, but both return `*anthropic.BetaComplianceSettings` and an error.

```go
client.Beta.Organization.ComplianceSettings.Get(ctx context.Context, query anthropic.BetaOrganizationComplianceSettingGetParams) (*anthropic.BetaComplianceSettings, error)
client.Beta.Organization.ComplianceSettings.Update(ctx context.Context, params anthropic.BetaOrganizationComplianceSettingUpdateParams) (*anthropic.BetaComplianceSettings, error)
```